Contracts, commitments and renewals account for eight of the tools that an AI assistant such as Claude can use to query Tabs. Renewals are covered by `renewals_list`, and commitments by `commitments_list` and `commitments_get`. For contracts there are `contracts_list` and `contracts_get`, plus `contracts_usage_get`, `contracts_performance_obligations_get` and `contracts_billing_term_groups_get`. All eight belong to the Tabs MCP (Model Context Protocol) connector.